# Code review: token checks in a protected MCP server

A pull request for an OAuth-protected Model Context Protocol (MCP) server, written in TypeScript, proposed this helper:

```ts
function isValid(token: string): boolean {
  const claims = JSON.parse(atob(token.split(".")[1]));
  return claims.aud === "api";
}
```

**Comment 1: replace the hand-written validation.** Please don't decode and judge tokens yourself. Signature checks, claims validation, and authorization decisions belong to well-tested libraries. This function doesn't verify a signature at all.

**Comment 2: `api` is the wrong audience.** The audience (`aud`) names the service a token is meant for, and it must always be validated, since our authorization server can correctly sign a token that is intended for a different service. Several servers can share a value like `api`, so it must not be accepted. Compare exactly with this server's URL, or with an identifier the authorization server uses for this server alone.

**Comment 3: nothing excludes ID tokens.** The server should take access tokens only and never an ID token. If our authorization server follows RFC 9068, require a `typ` header of `at+jwt` or `application/at+jwt`. Confirm that first: the example servers in MCP's authorization guide skip the `typ` check because many authorization servers set another value.

**Comment 4: the issuer is unchecked.** Accept one issuer. Tokens from other issuers or tenants should be rejected, and the only exception is a server that is meant to be multi-tenant, which this one is not.

**Verdict:** changes requested.